CMEK (customer-managed encryption keys) on Claude Enterprise encrypts artifact content in conversations and in the **Artifacts** tab. The covered types include Claude Design, Claude Slides, Claude Docs, Claude Data, Claude Motion, Claude Sheets, Claude Whiteboards and design systems, which are in beta. One related product is treated differently: data from the standalone Claude Design app at claude.ai/design, which is retired, might not be encrypted under the customer's key.